**Q: What's a Claude for Manufacturing skill supposed to do when a field it expects from another skill just isn't there?**

The handoff contract between the two skills decides that in advance: every field declares what the consumer does when it is absent. Only three behaviors are permitted.

- **Required:** the consumer blocks and says which field is missing and which skill should supply it.
- **Degrades:** the consumer proceeds and states the limit in its output, in words.
- **Optional:** the field is genuinely additive, so its absence needs no comment.

"Guess" and "default silently" are not permitted behaviors. Under `shared/absent-is-not-zero.md`, an absent field is never read as a zero, an empty list or a clean result.